**Removing a session's header entirely**

Sometimes the goal is for a session's header to reach neither the destination host nor the request hook (the executable named `request` that runs before Anthropic's check), such as a method override header that a server would honor. Claude Code's self-hosted Agent Proxy can delete that header from each request it decrypts, leaving Anthropic's check with the name and no value. The environment variable for this is `SELF_HOSTED_AGENT_PROXY_STRIP_HEADERS`. It removes what the session sent, so when a saved credential sets the header, the host receives that one.